Priya maintains a deployment shortcut for her team's Claude Code setup. Every few weeks someone asks her which release they have and what changed, and she has to dig through old commits to answer.

The command-development skill in the plugin-dev plugin (repository anthropics/claude-plugins-official) shows a pattern for this in its `documentation-patterns.md` reference. The version history goes in an HTML comment inside the slash command's own Markdown file, where users and maintainers can reach it immediately. The comment carries the fields VERSION, LAST UPDATED, AUTHOR, a dated CHANGELOG, MIGRATION NOTES, DEPRECATION WARNINGS and KNOWN ISSUES. The sample begins like this (shortened):

```markdown
<!--
VERSION: 2.1.0
LAST UPDATED: 2025-01-15
AUTHOR: DevOps Team

CHANGELOG:
  v2.1.0 (2025-01-15):
    - Added support for YAML configuration
    - Improved error messages
-->
```

Priya puts her own values in those fields and adds the migration, deprecation and known-issue blocks below the changelog.